**Path parameters of Remove Workspace From Service Account**

Remove Workspace From Service Account, in the Claude API's beta organization API, takes two path parameters, and both are strings. `service_account_id` is the ID of the service account, and `workspace_id` is the ID of the workspace that it is being removed from. They appear in the path in that order:

```
DELETE /v1/organizations/service_accounts/{service_account_id}/workspaces/{workspace_id}
```